Two habits from earlier Claude API integrations need review before a switch to the model that Anthropic, on February 5, 2026, called its most intelligent for complex agentic tasks and long-horizon work. Seeding the assistant's message with opening text, known as prefilling, is unsupported there. Setting thinking by hand through `type: "enabled"` plus `budget_tokens` was marked deprecated. The model with both of these conditions is Claude Opus 4.6.